**Zoom plugin virtual-agent skill: preferred URL launch patterns**

The virtual-agent skill of the partner-built Zoom plugin for Claude (anthropics/knowledge-work-plugins) lists three preferred URL launch patterns for Zoom Virtual Agent. They stand in contrast to the `openURL` command JSON payload, which 2024 sample code comments mark as deprecated.

1. DOM anchor links carrying this attribute:

```html
target="_blank"
```

2. A call made in a JavaScript context:

```js
window.open()
```

3. Native URL interception in WebView delegates.